**`claude doctor` and `/doctor`**

`claude doctor` prints installation and settings diagnostics for Claude Code straight from the terminal, without starting a session. The report is read-only and includes install health, validation errors in settings files, and eligibility for Remote Control. The similarly named `/doctor` is a setup checkup run inside a session, and it can also apply fixes.

```bash
claude doctor
```